**When a stored Google refresh token stops working**

A refresh token saved by in-app Google sign-in can expire, or it can be revoked, for example when a user revokes the app on their Google Account's third-party connections page. In Claude Desktop on 3P with Google Cloud's Agent Platform (formerly Vertex AI), the user recovers by going through Google's consent flow in the browser once more. The way to get there is to click the prompt that the app displays, labeled **Sign in again**.